**Optional headers for Archive Service Account**

*I'm writing a thin HTTP wrapper around the Claude API call that archives service accounts. Apart from auth, which headers should my function let callers pass, and are they mandatory?*

The beta Archive Service Account endpoint, `POST /v1/organizations/service_accounts/{service_account_id}/archive`, defines two headers, and both are optional. `anthropic-version` is a string; a sample value is `2026-10-21`. `anthropic-beta` is an array of `AnthropicBeta` values. Your wrapper can expose both as optional arguments.

Authentication is the part that callers cannot skip. The request needs an OAuth access token with the `org:admin` scope, and Admin API keys are not accepted.